The managing partner of a small architecture studio wants to know which clients have not yet paid, and then to look closely at one large invoice before calling the client. The studio's invoices are in BILL.

With BILL connected to Claude, two tools handle receivables, the money that customers owe a company. They are `receivables_list_invoices` and `receivables_get_invoice`. As the names indicate, the first lists invoices and the second retrieves one invoice, which matches the partner's two steps. BILL's listing in the Claude marketplace says that Claude can search invoices and summarize what is outstanding, so the partner can begin by asking which invoices are outstanding and then ask about the large one. These are the only two receivables tools among the integration's ten, and access through them is read-only.